**Q: I'm using the mcp-server-dev plugin to package a local server. Is the manifest format written down anywhere, or do I have to guess at the fields?**

It is documented. MCPB is the format that packages a local stdio MCP server with its runtime so users can install it without Node or Python, and the plugin's `build-mcpb` skill handles that packaging. The skill ships a reference file, `manifest-schema.md`, describing the MCPB manifest schema v0.4. You'll find it in the GitHub repository anthropics/claude-plugins-official at `plugins/mcp-server-dev/skills/build-mcpb/references/manifest-schema.md`. The reference is validated against the JSON schema at `github.com/anthropics/mcpb/schemas/mcpb-manifest-v0.4.schema.json`, and it covers the top-level fields along with the `server`, `user_config` and `compatibility` blocks.